**Provisioning rule for a synced group: who it places**

A provisioning rule in Claude for Government places the people of a SCIM-synced directory group in an organization. A tenant administrator adds one that covers the group. The rule can also move a group member who already has an account in another organization, unless that person is a Primary Owner. It has limits: it doesn't place an account that is in no organization, and it doesn't place people on an email domain the tenant hasn't verified. People whose mapped seat tier has no free seats wait for one.